Three practical questions come up when scientists work with AI. How can an AI help analyze sensitive data if the data itself is never shared? How do you get an answer you can verify, one that displays its code, its assumptions and its sources? And once an entire workflow is delegated, how do you test whether the output deserves trust? Claude Academy's beta course AI Fluency for Scientists teaches all three skills.